BigQuery data can leave through the self-hosted Agent Proxy for Claude Code even when `SELF_HOSTED_AGENT_PROXY_BLOCK_DANGEROUS_CLOUD_CALLS` is `all` or lists `read-only`, since queries and jobs pass those blocks. Any dataset or bucket that gives the proxy's Google Cloud identity write access is a possible destination for a job. Restricting the identity's BigQuery roles to BigQuery Job User and BigQuery Data Viewer is required, yet exports remain possible under both. The tool for limiting where the data can go is VPC Service Controls.